**One request or two for a result plus a question?**

A report job completes just as the user types a follow-up question, after Claude has ended its turn. Normally both fit in one `user` message, result first and question second. On Claude Haiku 5.5 they are split: the result is sent alone, and the question waits for Claude's response, because that model more often disregards the result when the user's text accompanies it. Had the job not finished, the question would simply be sent and the call would keep running. The result here is a late result of the Claude API's async tools.